In Claude Code, the `claude-api` skill is bundled, so there is nothing to install. It is an Agent Skill that provides Claude with reference material for the Claude API and its SDKs. The skill activates automatically when you ask Claude to help build something with the Claude API, and also when your project already imports an Anthropic SDK. To invoke it directly, type:

```text
/claude-api
```